**Q: I thought the Long-Horizon Coding Agent demo's CDK stack sets up the AgentCore execution role for me, so a brand-new AWS account should deploy cleanly. Correct?**

That isn't how it works. As LEARNINGS.md in anthropics/riv2025-long-horizon-coding-agent-demo describes it, the CDK stack attaches policies to an AgentCore execution role whose name is passed in as a context value:

```
-c agentCoreRoleName=<ROLE_NAME>
```

`<ROLE_NAME>` is your execution role's name, for example `claude-code-agentcore-role`. On a fresh account that role doesn't exist yet, so the stack has nothing to attach the policies to. The first deploy failed for this reason, and its rollback left an orphaned ECR repository behind. LEARNINGS.md calls this an IAM role and CDK chicken-and-egg problem, and solves it with a two-pass deployment in which the role is created manually.